When choosing which response metadata to store from an OpenAI SDK evaluation of Claude, it helps to know what will actually hold data. Anthropic's compatibility layer for the Claude API fills in the response identifier, object type, creation value and model name, through the fully supported fields `id`, `object`, `created` and `model`. Columns for log probabilities, service tier or fingerprint would contain nothing, since `logprobs`, `service_tier` and `system_fingerprint` are empty on every response.